The `output_config` argument of `MessageCreateParamsNonStreaming` is where a request inside a Claude Message Batch sets its effort. In the Anthropic Python SDK it takes a dict with an `"effort"` key, and it sits beside `model`, `max_tokens` and `messages` in that request's parameters. Anthropic's batch sentiment-classification example pairs `model="claude-haiku-5-5"` (Claude Haiku 5.5) with the value `"low"`.

```python
from anthropic.types.message_create_params import MessageCreateParamsNonStreaming

params = MessageCreateParamsNonStreaming(
    model="claude-haiku-5-5",
    max_tokens=1024,
    output_config={"effort": "low"},
    messages=[{"role": "user",
               "content": "Classify as positive/negative/neutral (one word): Great fit."}]
)
```